Ravi, an infrastructure engineer, keeps a wiki page of curl commands that his team copies whenever it sets up, checks or retires one kind of Claude Platform resource. Typos creep in, so he wants the four commands turned into a TypeScript tool.

Those commands hit /v1/tunnels, and the Anthropic TypeScript SDK wraps them in the beta Tunnels resource, `client.beta.tunnels`. Setting one up is `create({ ...params })`, a POST to /v1/tunnels. Checking one is `retrieve(tunnelID, { ...params })`, a GET to /v1/tunnels/{tunnel_id}. Retiring one is `archive(tunnelID, { ...params })`, a POST to /v1/tunnels/{tunnel_id}/archive. All three return a `BetaTunnel`. Only `list({ ...params })`, a GET to /v1/tunnels, differs, returning a `BetaTunnelsPageCursor`.

```ts
// client: the SDK client; params: each call's request parameters
const tunnel = await client.beta.tunnels.create({ ...params });
const same = await client.beta.tunnels.retrieve(tunnelID, { ...params });
const tunnels = await client.beta.tunnels.list({ ...params });
const archived = await client.beta.tunnels.archive(tunnelID, { ...params });
```